**Questions and Answers: Audiences and Setup for Vibe.co in Claude**

**What does connecting Vibe.co to Claude let an advertiser do?**
Vibe.co is a streaming TV advertising platform. With it connected, an advertiser can plan, launch and optimize campaigns by conversing with Claude.

**How does Vibe.co describe the benefit?**
Its Claude marketplace listing makes a before-and-after claim: "TV advertising used to take a big budget and weeks of back-and-forth. With Vibe.co and Claude, it takes a conversation."

**Which audiences can a campaign target?**
The listing names five kinds. They are the advertiser's own CRM (customer relationship management) lists, website visitors, lookalikes, B2B company lists and Walmart Audiences.

**Which tools let Claude list audiences?**
Claude gets six audience-listing tools from the connection:

- `list_crm_audiences`
- `list_company_list_audiences`
- `list_firmographic_audiences`
- `list_lookalike_audiences`
- `list_url_matching_audiences`
- `list_public_audiences`

**Do the targeting options and the audience tools come to the same number?**
They do not. The listing describes five targeting options in words, while its tool list contains six tools for listing audiences. CRM, company lists and lookalikes appear by name in both places.

**What does someone without a Vibe account need to do?**
A newcomer first creates an account at vibe.co, which is free. The account is then connected to Claude from Vibe.co's page on the Claude marketplace.